**Our Claude agent sometimes appends dozens of tool calls and results between two requests, and the earlier conversation stops being read from cache. Nothing was edited. Why?**

You have probably outrun the lookback window. With prompt caching on the Claude Messages API, you mark a content block with `cache_control` (a cache breakpoint), and the cache write happens at that block. A later request can find the earlier entry only if it lies within a limited distance behind the new breakpoint.

When a growing conversation pushes the breakpoint 20 or more blocks past the last cache write, that prior entry sits outside the window. A single breakpoint is sufficient for most prompts, but this situation is one of the exceptions that calls for multiple breakpoints. A prompt can contain up to 4.